**Q: Is there a command-line way to hit the Claude Tag API? Do I have to pass the beta header by hand?**

Yes to the first, no to the second. The `ant` CLI groups the Claude Tag API endpoints under this command prefix:

```
ant beta:organization:claude-tag
```

The CLI adds the `anthropic-version` and `anthropic-beta` headers to each request for you. The SDK does the same when you call the endpoints under `client.beta.organization.claude_tag` (or your language's spelling of it). Setting those two headers yourself is needed when you write cURL requests. Keep in mind that the Claude Tag API is in beta and open to Claude Enterprise organizations only.